Learning objectives in a Claude Cookbooks introduction follow a fixed formula, `[Action verb] [specific capability] [context/constraint]`, and sit beneath the line "By the end of this cookbook, you'll be able to:". Three bullets take that form, and an author with an advanced outcome to list may add a fourth. One or two closing sentences then say how the pattern carries over to other use cases. This layout is the introduction template of the cookbook-audit skill's style guide in the anthropics/claude-cookbooks repository.